`limited` is the one `networking` choice for a Claude Managed Agents environment that restricts the web tools. An environment is the sandbox config, reusable across agents. Under `limited`, `web_search` and `web_fetch` are confined to the hosts listed in the environment's `allowed_hosts`, and if that list names no hosts, they return no page or search result. No other networking choice narrows what these two tools can reach.